**Which mode an S3 folder is mounted in at sandbox start**

Every time the sandbox of a Managed Agents session (beta) on Amazon Bedrock starts, a mounted S3 folder gets the mode chosen at session creation: read and write, or read only. The session object echoes that setting, and it should not be read as a live status, since the folder's current mode is not what it shows. The setting appears on the `s3_mount` entry of `resources` under the name `mount_as`:

```json
"mount_as": "read_write"
```

The other possible value is `"read_only"`.